A price target, a BUY/HOLD/SELL rating, a percentage upside and three to five key catalysts are the headline results of one step in Anthropic's equity research initiation workflow. Supporting them are a DCF (discounted cash flow) with sensitivity tables, a set of 5-10 peer companies summarized statistically, a football field of valuation ranges and, where they apply, precedent transactions. All of this fills a 4-6 page written analysis plus Excel tabs, drafted for review by a qualified professional. The step is Task 3, Valuation Analysis, of the initiating-coverage skill in the financial-services GitHub repository.